Up to 10 people can be enriched per call when the `sequence-load` skill of the Apollo plugin for Claude Code and Cowork processes approved leads for an Apollo.io outreach sequence. Each person is identified by `first_name`, `last_name` and `domain`, and the skill sets `reveal_personal_emails` to `true`. Enrichment comes only after the user confirms the candidate list, and the tool that performs it is `mcp__claude_ai_Apollo_MCP__apollo_people_bulk_match`.